**Deciding which plugins members can use in claude.ai and Cowork**

When a company on a Claude Team or Enterprise plan wants to control the plugins that its people can use in claude.ai and Cowork, that decision belongs to the organization's Owners. They make it in Organization settings, on the page named Plugins & skills. The direct address of that page is https://claude.ai/admin-settings/skills.